**Hand-writing the Claude Desktop on 3P config for Claude Platform on AWS, no export from the app. Provider and credential values?**

Set `inferenceProvider` to `anthropicAws`. Set `inferenceCredentialKind` according to the authentication method:

| Method | `inferenceCredentialKind` |
| - | - |
| AWS sign-in | `interactive` |
| AWS profile | `vendor-profile` |
| API key | `static` |
| Helper script | `helper-script` |

AWS sign-in and AWS profiles also need `inferenceModels`, because with those two methods you list the models yourself, using Claude API model IDs such as `claude-sonnet-5-5`. These keys come in addition to the connection keys: `inferenceAnthropicAwsRegion` and `inferenceAnthropicAwsWorkspaceId` for every method, plus the keys of the method you chose, such as `inferenceBedrockProfile` for an AWS profile.